**Q: Once the redacted 8D is ready, does Claude for Manufacturing send it to the customer?**

It does not. In the plugin's root-cause-capa skill, the redacted pack is a draft. It is produced in the customer's controlled template and handed to a person, and the skill itself never sends it. Before anything customer-facing leaves, the quality owner has to review and approve the redaction diff, which is the side-by-side list of every change between the internal 8D (the corrective-action report) and the customer version, each with its reason. The skill identifies this review as Chain 2's closing approval gate.